**Rolling Claude out to an organization**

Bringing Claude to an organization raises matters of identity, governance, and enablement for the admins and IT staff in charge. Claude Academy supports that work with admin guides on those three subjects, found through the "For admins and IT" entry. An administrator with 20 minutes available can also take a tutorial of that length, listed as the "Claude Enterprise Administrator Guide."